Claude designs interactive PDF forms for a range of purposes, including event registration forms, client intake forms, feedback surveys and application forms. An interactive PDF is one that recipients fill out in their PDF reader using elements such as text fields, dropdowns and checkboxes. Claude tailors each form to the requirements that the user describes, such as the information to gather and the sections to include.